Midway through a large codebase migration, a developer wants to change the agent settings of the live session. The call fails with a 400. She presses her tool's stop button, retries, and gets the same error.

In Claude Managed Agents (beta), changing a session's `agent` through `sessions.update()` is refused with a 400 and `workflow_run_open` as long as any workflow run is open. A workflow run is the multi-thread job an agent starts under dynamic workflows, and a paused run counts as open. Her stop button sends `user.interrupt`, which stops the agent's turn but ends no run, so the block stays.

Two routes clear it. She can send a `user.message` asking the agent to stop its runs, or she can wait until every run has sent `workflow_run.status_ended`. Waiting may stall, since a paused run might not end by itself. After that, she retries the update.